**Is there really no model with non-beta computer use everywhere?**

*I concluded that each cloud needs its own model choice for Claude's desktop control. Please tell me I'm wrong.*

You are: six models have the computer use tool (screenshot, mouse and keyboard control) available, outside beta, on all listed platforms. They are Claude Opus 5.5, Claude Opus 5, Claude Opus 4.8, Claude Sonnet 5.5, Claude Sonnet 5 and Claude Haiku 5.5.

"All" covers the Claude API, Claude Models on Google Cloud (Anthropic managed and Google managed), Microsoft Foundry (hosted on Anthropic and hosted on Azure), Amazon Bedrock, Amazon Bedrock (bedrock-runtime) and Claude Platform on AWS. Watch the tool version, though. Some models, such as Claude Opus 5.5 on the Claude API, accept only the `computer_toolset_20260801` toolset and return a 400 error for earlier versions.